A "think step by step" instruction is not needed when using the Claude API's thinking feature, because thinking already does that work before Claude answers. Start without the instruction. If answers are shallow, raise effort first: effort sets how many tokens Claude spends on the whole response, including how often and how deeply it thinks. After that, steer thinking from the prompt.